Some tasks given to Claude require visiting a website: moving between pages, reading what is on them, clicking, and typing. For those cases, the Claude desktop app opens a browser in its side panel, where Claude carries out these actions. The feature is the browser built into Claude Cowork, which Anthropic announced on August 26, 2026.